**Q: A colleague told me that a long comment on an internal helper can get flagged in review on anthropic-sdk-typescript. Is that true?**

It is. REVIEW.md, which holds the review instructions for the anthropic-sdk-typescript repository, reports as Important a comment that runs past three lines on a symbol that is not public. The three-line limit is tied to non-public symbols, so an internal helper falls under it.

The same rule also reports a comment that restates the code. That part carries no length condition, so a one-line comment that only repeats what the code says qualifies too.